A trivia night company generates a large table of questions, answers and categories in a single request. Its developer assumes that a bigger job deserves the top setting and is about to choose `max` effort for Claude Fable 5.1.

For long deliverables like this table, the simplest approach is `high` effort, which is the recommended starting point. The reason is how Claude Fable 5.1 behaves above it: at `xhigh` and especially `max`, it can think longer, and it might draft much of a long deliverable in its thinking before writing it again as the reply, adding wait time and output tokens.

Moving up should follow evidence. The developer can generate tables at `high`, compare them with tables from `xhigh` or `max`, and switch only if the comparison shows a measured quality gain. After a switch, `max_tokens` needs room for the thinking as well as the reply.